Two colleagues compare notes over lunch. One signed up for a video editing account on her own, and the other uses it under his employer's company-wide contract. They want to know whether the same model sits behind the assistant in each case. The product is Descript, where editing text edits the video, and the assistant is Underlord, its Claude-powered AI agent. In January 2026, Descript shipped major updates to Underlord and set the models by customer type. Claude Sonnet 4.5 became the default model for self-serve users, and Claude Opus 4.6 was the model for enterprise customers. As of that release, her self-serve account defaulted to Sonnet 4.5, while his enterprise account was the kind that got Opus 4.6.